Support logs for a home-repair helpline bot show a rare failure. Claude refuses a question, the bot retries on another model with the discount token from the refusal, the API answers with a 400 error, and the customer sees a blank reply.

The bot is using fallback credit, a beta Claude Platform feature (header `fallback-credit-2026-07-01`) that bills such a retry at cache read prices. Most of these retries redeem the token on the first go. For the few that get rejected with a 400, the application should send a simpler retry, so the customer still receives an answer.

Simpler means stepping down. If continuing the partial response fails, resend the original request with the token. If that fails as well, resend it without a token at the normal price, unless server tools have run. In the Python SDK, catch `anthropic.BadRequestError` to trigger each step.